The `actor` dimension in the Usage and Cost Analytics API, a beta part of Claude Platform that reports historical token usage and cost, names the identity a request is attributed to. That identity is a user, a service account, or a federated cloud identity. The third kind means an AWS or Google Cloud principal, and it applies to organizations that access Claude through their cloud platform. An API key is the fallback: it fills the `actor` role only when no user, service account, or cloud principal is behind the request.